**Troubleshooting: "I asked Claude for an image and didn't get a photo or illustration"**

**Symptom.** You asked Claude to create a photo, or an illustration such as artwork for a poster, and expected the sort of result an image-generation tool returns.

**Cause.** Photos and illustrations of that kind are outside what Claude generates. Claude does not work like an image-generation tool.

**What to do next.** The answer depends on why you wanted the image.

*You wanted to understand a process, a structure, or a set of numbers.* Ask for a diagram, a chart, or an interactive visual instead. Claude can build these directly in your conversation, using HTML and SVG to generate them. A request for "a picture of how a bill becomes a law" can be restated as "a diagram of the steps by which a bill becomes a law." This feature is in beta and is offered on Claude web and desktop.

*You already have an image and want help with it.* Upload it. Claude is able to view images that you upload and analyze them, even though it does not generate photos or illustrations as image-generation tools do.

*You need an actual photo or illustration as the end product.* That is the job of an image-generation tool.

**Where to read more.** In the Claude Help Center, the beta feature for diagrams, charts, and interactive visuals appears under the title "Custom visuals in chat." Image uploads are covered in "Uploading files to Claude."